To show how a valuation shifts under different assumptions, a discounted cash flow workbook can test three pairs of inputs. Cost of equity components are tested with beta against the risk-free rate; top-line growth and operating leverage with revenue growth against EBIT margin; and enterprise value's response to the discount rate and perpetuity growth with WACC (weighted average cost of capital) against terminal growth. DCF Model Builder, the `dcf-model` skill in anthropics/financial-services, requires these three tables and places them at the foot of the DCF sheet.